A product manager at a small research firm has an idea for an assistant that looks things up online and runs calculations. Before asking her engineers for time, she would like a ready-made starting point so she can see these abilities working.

Playground in the Claude Console includes templates for features like code execution and web search. Playground is the current name of the tool once called Workbench. She opens it, chooses the web search template to try the lookup half of her idea, and then chooses the code execution template for the calculation half. Anthropic says Playground lets a person try an API feature before writing any code, and every run displays the full SDK request and the API response, which she can show to her engineers.